# Worked example: routing toolset member calls in Python

An application on the Claude Messages API declares both client toolsets. Each entry brings a fixed set of member tools whose names, descriptions and input schemas come from Anthropic, while the application carries out every call.

```json
[
  { "type": "computer_toolset_20260801", "allowed_callers": ["direct"] },
  {
    "type": "browser_toolset_20260801",
    "configs": { "javascript_exec": { "enabled": false } },
    "cache_control": { "type": "ephemeral" }
  }
]
```

Neither entry has a `name`. The three optional fields are `configs`, `cache_control` (valid on the entry only) and `allowed_callers` (which takes only `["direct"]`).

Both toolsets have a `screenshot` member, and a custom tool could share a member's name too, so `name` alone is ambiguous. A member's `tool_use` block also carries `toolset_name`, either `computer` or `browser`, and the pair makes a unique key. This Python function treats blocks as dictionaries; `handlers` maps keys such as `("browser", "screenshot")` to your own functions.

```python
def run_calls(blocks, handlers):
    outcomes = []
    for block in blocks:  # tool_use blocks, in order
        key = (block.get("toolset_name"), block["name"])
        handler = handlers.get(key)
        outcomes.append((block, handler(block["input"]) if handler else None))
    return outcomes
```

Handlers receive `input` directly, since it holds the member's parameters with no `action` field to unwrap. The loop is sequential because several member calls in one turn are a batch action, which must be run in order.

When building results, remember that `toolset_name` is echoed by member results only. A missing handler needs care as well: `javascript_exec` is disabled here and so removed from the tools Claude receives, and if a call names it anyway, the application returns an error `tool_result`.

The member list stays fixed for a given `type`; new members appear only under a new dated one.